`client-letter` is a skill in the legal-clinic plugin ("Claude for Law School Clinics") in Anthropic's GitHub repository anthropics/claude-for-legal. It handles routine client correspondence from templates: appointment confirmations, document requests and brief "we filed it" updates. Its purpose is to keep clinic students from typing the same letter every week. The scope is routine correspondence only, and the skill's description says it is "NOT substantive advice."